A student writing her first Zoom app for Windows has found two ways to read the system's message queue and cannot tell which belongs where. The Zoom plugin's Windows message loop guide sorts them by purpose. It recommends `PeekMessage()`, which returns at once when nothing is queued, in three cases: waiting for Zoom SDK callbacks with a timeout, needing to check other conditions, and combining message processing with other work. It recommends `GetMessage()`, which waits until a message arrives, for the main application message loop, when efficient CPU usage is wanted, and as the standard Windows application pattern.

For her app, that means the wait for the authentication callback, which needs a timeout, uses `PeekMessage()` with a small sleep added, while a main loop that only handles messages can use `GetMessage()`.